**What Anthropic publishes about Claude Haiku 4.5**

Claude Haiku 4.5, released on October 15, 2025, is accompanied by several public references. Three of them are easy to confuse because they all describe the model in some way, yet each answers a separate question.

The *system card* is about safety. Anthropic publishes one for Claude Haiku 4.5 at https://www.anthropic.com/claude-haiku-4-5-system-card, and it reports the safety evaluations carried out on the model together with the decisions made about deploying it.

The *system prompt*, despite its similar name, is a different document. It is the prompt that Claude Haiku 4.5 runs with on claude.ai and in the Claude apps. Anthropic makes its text public in the system prompts release notes, which form part of the Claude Platform documentation. A developer curious about what instructions the model receives in those apps can read them there.

The *Model deprecations page* deals with time. It gives the lifecycle status of every Claude model and the retirement commitments attached to each. Claude Haiku 4.5 stands at Active (legacy): it remains available, while Claude Haiku 5.5 has become the current Haiku model. The commitment for Claude Haiku 4.5 is that retirement happens no sooner than October 15, 2026. That date is an earliest bound and not an announced retirement day.

In practice, a question about how Claude Haiku 4.5 was evaluated goes to the system card, a question about its prompt on claude.ai goes to the system prompts release notes, and a question about how long it will be offered goes to Model deprecations.